On Monday, Aisha asked Claude a dozen short grammar questions. On Tuesday she had it research competitors online, crunch the numbers with code, and build a slide deck, and she noticed far more of her Pro plan's allowance had gone after that single request.

That pattern is expected in the new Claude experience, which merges Claude Cowork and chat. Everything she does with Claude, quick or long, counts toward her plan's usage limits. Longer agentic tasks, where Claude works through multiple steps on its own by searching the web, running code, or creating files, generally use more than a quick question does. Aisha can see her current usage in Settings > Usage. The merged experience is offered on Pro, Max, and Ultra plans, and on Team and Enterprise plans where Chat and Cowork unified is turned on.